**Design note: a nightly repository agent with Claude Managed Agents on Google Cloud**

*Goal.* Run an agent every night against our code repositories, using Claude Managed Agents through Claude Models on Google Cloud (Anthropic managed), the Claude API that Anthropic operates behind our Google Cloud project.

*Building blocks.* Sessions are available on this offering. The other Managed Agents pieces in the design are in beta: agent configurations, scheduled deployments for the nightly trigger, GitHub access, vaults, permission policies and session budgets. If one agent proves too small for the job, multiagent orchestration is also in beta, with dynamic workflows and session threads. Outcomes, event deltas, memory stores and async tools round out the beta set.

*Sandbox choice.* Cloud sandboxes and self-hosted sandboxes are both offered in beta. We start with cloud sandboxes. Before any move to self-hosted sandboxes, someone must read the entries on memory stores and workers under "Features not supported" for this offering, because they affect that option.

*Shared features.* Some Messages API features also work with Managed Agents, the Files API and the MCP connector (beta) among them. We confirm details in the **Availability** section of each feature's page.

*Ownership risk.* The identity that creates the deployment matters. Access is checked at creation time only, for sessions and deployments alike. Revoking Google Cloud access from the creator won't end a session that is mid-run, and the nightly deployment won't re-check that identity before each scheduled run. Our shutdown plan therefore can't consist of removing IAM access. To halt the schedule, an operator pauses, updates or archives the deployment.